**I'm new to this and a little confused. If Claude Desktop has just one box now, how does it decide whether my message turns into a chat or a Cowork session?**

The device decides it. With unified Claude, which merges chat and Claude Cowork into a single message box in Claude Desktop, a message sent from a device that can run Cowork starts a Cowork session, and that session follows your Cowork settings. A message sent from any other device starts a chat. The same message can therefore open a Cowork session on one machine and a chat on another, depending on whether each machine can run Cowork.